A flooring retailer's website chat counts the digits in each customer message to guess whether Claude should reason first. "Is oak good for kitchens?" skips reasoning, and a tile quantity question triggers it. The guess is often wrong, and the developer wants to delete it.

Adaptive thinking replaces that guesswork: Claude decides dynamically when to think and how much. It is the recommended extended thinking mode for Claude 4.6+ models, so one request shape serves both kinds of question. In the Anthropic PHP SDK it looks like this:

```php
$message = $client->messages->create(
    model: 'claude-opus-5-6',
    maxTokens: 16000,
    thinking: ['type' => 'adaptive', 'display' => 'summarized'],
    messages: [
        ['role' => 'user', 'content' => 'Solve: 27 * 453'],
    ],
);
```

The `display` key is an opt-in that returns the thinking text in summarized form. On Claude Opus 5.6 thinking is always on, and `['type' => 'adaptive']` is equivalent to omitting the argument.